**A slow result with better answers is kept**

Consider two Claude API setups after a screening run: the first takes clearly longer but scores higher on the eval. Slowness alone doesn't remove it. Elimination on speed requires a gap larger than the measurement noise, together with no quality advantage and no cost advantage. Separately, a setup goes if it misses the quality bar by more than the margin written in the decision rules. Setups meeting either condition after the quick first pass of a latency sweep are the clear losers.